**Review notes on a draft Claude Team rollout plan for a nonprofit**

**Plan: "Paste the staff survey into Claude and adopt what it writes as our AI use policy."**
Drafting with Claude is a good step. An Owner pastes the anonymous check-in answers into the organization's Claude account and requests encouraged, ask-first and not-permitted lists, advice on which connectors to approve first or hold, and a three-sentence "you said, we decided" paragraph for staff. The plan omits the review: go over the result with the person who signs the policy before any of it is adopted.

**Plan: "Add every connector staff mentioned."**
Narrow this. Choose a day-one list and add only those under Organization settings > Connectors. You can also restrict what each connector may do across the organization, on Team as well as Enterprise.

**Plan: "The policy says a person reviews anything sent externally, so no setting is needed."**
One setting should reflect that rule. Open Organization settings > Artifacts and set outside sharing, which covers email invitations and links, to match it.

**Plan: "Tell staff that deleting a chat makes Claude forget it."**
This statement is wrong when memory is in use. What Claude remembered survives the deletion of the chat. Tell staff that they can delete individual memories.

**Plan: "Keep the signed policy in the director's private folder."**
Move it to a place staff can already reach, such as a shared Drive folder or the intranet. The AI use policy lookup skill in the Claude for Nonprofits plugin asks where the policy lives the first time someone uses it, and that person has to point to it through a connector or drop it into the chat. With memory on, Claude remembers it afterward.